**Q: How does Contact Manager for GoHighLevel deal with duplicate contacts?**

The `find-duplicates` skill handles them in four steps. It finds duplicate GoHighLevel contacts, explains why they look like the same person, suggests which one to keep, and tags the others after approval. The action it takes on the extra records is tagging, and that step waits until you approve it. The explanation and the suggestion come first, which gives you the reasoning for each match before anything is tagged. The skill belongs to the Contact Manager for GoHighLevel plugin, made by MakeBox AI and listed in the Claude marketplace, and is meant for questions about duplicates or doubles.